**Status-code cheat sheet for removing a coordinated project?**

*Short version, please: Compliance API, Delete project, new projects experience (`is_coordinated: true`). What does each response mean for my next step?*

| Response | Meaning |
| --- | --- |
| 200 | The project is gone. |
| 403 | Organization settings refused the delete. |
| 409 | Sessions block the delete, and nothing was deleted. |
| Timeout, 429, or 5xx | Handle it as a possible partial delete and follow the retry rules. |

For retries, use the first rule that matches. Don't repeat a call that returned `x-should-retry: false`. Repeat with backoff after a timeout or 5xx. After a 429, wait at least `retry-after` seconds. Sessions deleted by a partial call stay deleted. The endpoint is available to Claude Enterprise organizations with the `delete:compliance_user_data` scope.